**Pillow's `thumbnail` method for Claude API images**

Pillow, the Python imaging library imported as `PIL`, has a `thumbnail` method that the Claude Cookbook guide "Cost Optimization on the Claude API" uses to shrink an image before it is sent to Claude. The guide first copies the photo, then calls `thumbnail` on the copy with a 1280×720 bound:

```python
from PIL import Image

photo = Image.open("assets/damage_photo.jpg")
thumb = photo.copy()
thumb.thumbnail((1280, 720))
```

Applied to a 2048x1536 photo, this produced a 960x720 image in `thumb`.